Up to 3 automatic retries are what an MCP server gets in Claude Code 2.1.121 and later if a transient error interrupts its startup; previously it stayed disconnected. The same version also offered a way to keep every tool from a given server available at all times, with none held back by tool-search deferral. That behavior is turned on by setting `alwaysLoad` to `true` in the MCP server's config.